A solar-installation firm's field assistant has a "lookup took too long" chart that has shown zero for months, although technicians occasionally see a lookup give out. The chart counts the value `execution_time_exceeded`, chosen because the name sounded right.

The assistant uses `claude-opus-4-8` with the Claude API's tool search tool, the server-side search through which Claude discovers deferred tools (those marked `defer_loading: true`). The API defines `execution_time_exceeded` as an `error_code` value, but tool search does not return it. A timeout is reported as `unavailable`, the code for a search that could not run, which also covers the service being unavailable.

To fix the chart, the developer inspects HTTP 200 responses for a `tool_search_tool_result` block with content type `tool_search_tool_result_error` and counts those where `error_code` equals `unavailable`. That total includes outages as well as timeouts, so the chart's label should say so.